Before clearing a setting, the admin tool at a car-rental company should tell the operator where the current value originates. Its developer planned to guess by comparing channel and workspace values.

No guessing is needed with the Claude Tag API, a beta for Claude Enterprise organizations. Each channel or workspace object always includes `sources` (`Sources` in C# and Go), naming the level behind each setting's value.

For all settings except `instructions`, the answer depends on the kind of read. A read of stored values (`include_inherited` left at `false`) names the channel or workspace itself for a setting that is set, and gives `null` for one that isn't. A read of what applies (`include_inherited=true`) names whichever level sets the value. When no level does, the source is:

```json
{"type": "default"}
```

The tool wants the true origin, so it reads with `include_inherited=true`.